**I handle plugin policy for Claude Code at my company. Can we put our own wording on the trust warning, and can our mods run ahead of whatever people install?**

Claude Code covers each need with its own key, and the two have different scopes.

`pluginTrustMessage` adds your organization's text to the plugin trust warning. It belongs only in managed settings, the settings an organization deploys.

`prependPlugins` runs your organization's mods before every mod a user installs. You can set it in managed settings or in user settings, which live in `~/.claude/settings.json`.

Neither key is valid in the project file `.claude/settings.json` or the local file `.claude/settings.local.json`, so checking them into a repository is not an option.